**Alternatives to Haiku for 300k-token batch output**

A batch job that needs up to 300k output tokens per response is not restricted to Claude Haiku 5.5. Three Sonnet models qualify (Claude Sonnet 4.6, Claude Sonnet 5, and Claude Sonnet 5.5), along with five Opus models (Claude Opus 4.6, 4.7, 4.8, 5, and 5.5). In each case the request goes through the Message Batches API and includes the beta header `output-300k-2026-03-24`.